Prefetch, a loop change tested in the Claude latency optimization cookbook (November 2, 2026), fetches the claim up front so the agent does not have to make its first lookup. Across the models tested, it accounted for most of the gain in p50 (median) task time. On Opus 5.5 at low effort with fast mode, prefetch took about half a second off p50, from 2.9s to 2.4s. The eval's tasks need only a few model calls, so removing one lookup removes a large share of the total wait.